**Q: How does Anthropic's legal team draft PIAs with Claude?**

Two pieces work together, according to Anthropic's December 2025 article. The team uses MCP (Model Context Protocol) servers to connect Claude to a Google Drive folder of previous privacy impact assessments (PIAs). MCP is what lets information from other systems be pulled into Claude. Alongside that connection, a Skill, which is a file of instructions that Claude loads when relevant, instructs Claude on format and concerns. A lawyer can then ask Claude to write a new PIA based on the folder of earlier ones. Before this, writing the assessments from scratch was tedious even when they followed similar patterns.